Two habits keep a customized Claude tool loop able to finish. Put state changes behind a condition, leaving the beta SDK tool runner untouched when Claude makes no tool call so that it can exit. Also set an upper limit on the number of iterations. The limit is `max_iterations` in Python and TypeScript, while C# and PHP use `maxIterations`, Java uses `.maxIterations()`, and Go uses `MaxIterations`.